Users of a grant-writing assistant click "review all drafts" and then stare at a blank panel. Behind it, an agent on a self-hosted Claude Managed Agents server has started many reviewers in the background. To guess at progress, the developer has been asking the operations team to list what is open on the server.

The background job is a workflow run. Dynamic workflows, which are in beta, let an agent write a script that starts many agents and combines their results, and the server executes that script as a run. A client can follow a workflow run's states and events itself, so the web app can read progress from there. The server-side `sched` command with `runs` serves a different purpose: it lists open runs so that an operator can find the session ID and run ID needed to end one, and an ended run can't be resumed.